**Decision Guide: Keep, Trim or Drop a Part of the Corp Dev Tear Sheet**

This guide follows the Corporate Development (Corp Dev) template of the S&P Global plugin's tear-sheet skill (anthropics/financial-services repository), which profiles acquisition targets in 2 pages.

**Did the tools return ownership data?** If not, omit the Ownership Snapshot (section 7). If so, include a compact block on founder/family control %, PE sponsor details and institutional concentration, since ownership structure directly affects deal complexity and bears on integration.

**Is the part protected?** Business & Product Overview (section 2), the Financial Summary core table (section 5) and Integration Considerations (section 8) are never cut. The Financial Summary should also keep R&D and FCF conversion (FCF/EBITDA) prominent.

**Is the target public?** Then Valuation Context with peer comps is required and is not cut before the Ownership Snapshot.

**Does the content exceed 2 pages?** Work down this order, finishing each cut before starting the next.

| Order | Part | Action |
|---|---|---|
| 1 | Ownership Snapshot | Drop it entirely. |
| 2 | Customer Analysis prose under Revenue Mix | Trim it to 2 sentences max. |
| 3 | Valuation Context prose | Drop the interpretive paragraph and keep the peer comp table. |
| 4 | Precedent Transactions | Keep the "not available" note, removing it if space-critical. |
| 5 | Capital Structure prose | Drop the interpretive paragraph and keep the table. |
| 6 | Strategic Fit Analysis | Compress each bullet to 2-3 sentences max and keep the section. |